The example text in Section 5.3 Lifestyle Considerations of the NIH-FDA Phase 2/3 clinical trial protocol template asks participants to refrain from red wine, Seville oranges, grapefruit and grapefruit juice. A bracketed option extends the list to pomelos, exotic citrus fruits, grapefruit hybrids or fruit juices. The restriction runs from "[X days]" before the study intervention starts, a number the protocol writer specifies, until after the final dose. This wording is a guide to customize as needed. The template is included in Anthropic's clinical-trial-protocol skill in the anthropics/healthcare repository.